Ravi's security-tooling company shows a "Red Team Access" badge whenever a newly registered customer's cyber status reads `active`. A colleague suspects the badge appears too often.

The data comes from `programs` in the response of the Claude API's beta Create User Profile endpoint. Its `cyber` entry covers the Cyber Verification Program and its `efs` entry covers Enterprise Frontier Safeguards. Anthropic's example shows:

```json
"programs": {
  "cyber": {
    "requirements": null,
    "status": "active",
    "tiers": {
      "a": {"status": "inactive"},
      "b": {"status": "inactive"},
      "c": {"status": "inactive"}
    }
  },
  "efs": null
}
```

An `active` status therefore doesn't imply an active tier: access to earlier models alone also reads `active`. Tiers are `a` (Specialized Access), `b` (Red Team Access) and `c` (Defense Access), and none implies another, so Ravi should read tier `b`. The `programs` object is absent under `user-profiles-2026-09-04` and earlier beta headers.